To see what was spent through a Claude apps gateway over a range of dates, an admin can ask for a total or break the figure down by developer, by day or by identity provider (IdP) group. Grouping works from a day-by-day record of which IdP groups each developer belonged to; gateways that have `admin:` set store it for the period given by `admin.identity_retention_days`. Both pieces came with Claude Code 2.1.317, and the report is read from the admin API at `GET /v1/organizations/analytics/cost`.